Starting a legal project from an ongoing Claude conversation or workflow is the purpose that one law firm gives for its connector. By the firm's account, a user opens a matter, asks questions, answers comments from their attorney and downloads the redlined document, all through Claude, and works with the firm's same counsel. That claim is made by General Legal about the General Legal connector.